**Managing federation rules from TypeScript**

Five operations exist for federation rules in the Anthropic TypeScript SDK, all in beta. POST /v1/organizations/federation_rules creates a rule, and GET on that path lists rules as a `BetaFederationRulesPageCursor`. For one rule, GET /v1/organizations/federation_rules/{federation_rule_id} reads it, POST on that path updates it, and POST with `/archive` added archives it. Apart from listing, each call hands back a `BetaFederationRule`. The methods, in that order, are `create`, `list`, `retrieve`, `update` and `archive` on `client.beta.organization.federation.rules`.

```ts
// client: SDK client; params: request parameters
client.beta.organization.federation.rules.update(federationRuleID, { ...params }); // -> BetaFederationRule
client.beta.organization.federation.rules.list({ ...params });                     // -> BetaFederationRulesPageCursor
```